**Missing spans at the end of a clean run**

Priya maintains a nightly script that uses the Claude Agent SDK to summarize support tickets. The script finishes without errors, yet on some nights the last few steps never show up in her tracing dashboard. Those nights coincide with heavy load on her OpenTelemetry collector, the service that receives the data.

The explanation lies in how the Agent SDK exports telemetry. The SDK runs the Claude Code CLI as a child process, and the CLI collects telemetry into batches that it sends on an interval. When the process exits cleanly, the CLI tries to flush whatever is pending, but it waits only for a short timeout. A collector that answers slowly can miss that window, and spans get dropped.

Priya can shrink the exposure by lowering `OTEL_TRACES_EXPORT_INTERVAL`, `OTEL_LOGS_EXPORT_INTERVAL` and `OTEL_METRIC_EXPORT_INTERVAL`, for example to `"1000"` each. Traces are in beta and need `CLAUDE_CODE_ENHANCED_TELEMETRY_BETA=1`.